Mei is a financial analyst learning Python so that she can ask her budget database questions in plain language. Reading the sample code she was given, she is puzzled: the line that creates the connection to Claude has empty parentheses, and she wonders where her secret key goes.

In the Claude Cookbook guide "Text to SQL with Claude" (published September 23, 2024), the key is set earlier, in the `ANTHROPIC_API_KEY` environment variable. The client from the `anthropic` Python package is then created with no key argument, and the model name is kept in a constant:

```python
import os
from anthropic import Anthropic

os.environ["ANTHROPIC_API_KEY"] = "YOUR_ANTHROPIC_API_KEY"

client = Anthropic()
MODEL_NAME = "claude-sonnet-5-5"
```

Mei should keep this order, setting the variable first and calling `Anthropic()` afterwards, with her real key in place of the placeholder.